**Q: Under what circumstances does retrying refusals in the Claude SDK actually make sense?**

Three situations point to client-side fallback, the beta middleware that moves a refused Messages API request to the next model you've listed. The first is that you already call Claude through the SDK, but the API can't perform the retry for your model or platform. The second is that you'd like one setting on the client to apply to every request it sends. The third is control: you want to pick the fallback models yourself and have each conversation remain on whichever model answered. Where server-side fallback is available to you, use that instead, since it takes one request rather than two. Direct HTTP callers and apps needing custom logic should write their own retry with fallback credit.